**HIPAA-ready organizations and the Claude Desktop migration**

A HIPAA-ready Claude Enterprise organization receives less from Claude Desktop on a cloud provider than other organizations do. It migrates no skills, local MCP servers, extensions, plugins, or plugin marketplaces. Its users also see no instructions or **Notes from Cowork** to add in **Settings > Privacy > Import**. An organization that needs HIPAA should be made HIPAA-ready before users first sign in to Claude Enterprise.